**Further topics in MCP's transport priority area**

HTTP-Native Transport Unification and Hardening, a priority area of the Model Context Protocol (MCP) roadmap updated 2026-11-16, reaches past its two listed deliverables of HTTP over stdio and caching. The maintainers also want to look at three more topics: standardized error handling across all surfaces, capability scoping for tool lists after Specification Enhancement Proposal SEP-2575, and providing servers with configuration options in a secure way. These are stated as intentions to examine, and roadmap priorities may shift.